A QA tester has been discussing a checkout bug with Claude in the same thread since morning. At noon, an admin announces that GitLab is now connected. The tester keeps going in that thread and finds that Claude isn't drawing on GitLab, although a teammate's fresh thread uses it.

The difference comes from how Claude Tag handles a newly added connector. New threads pick up the GitLab connector on their own. In an existing thread, the user has to ask Claude to use the service by name. The tester can stay in the thread and write something like "@Claude use GitLab to check the issues for this bug", giving the full project URL so that Claude can read the project through the API. Starting a new thread also works, in any channel where the connector is on.